Deleting a phone number from a Claude chat corresponds to the tool `agents_delete_phone_number`. MCP servers have a pair of tools, `agents_create_mcp_server` and `agents_delete_mcp_server`, and procedures have another pair, `agents_create_procedure` and `agents_compile_procedures`. All five are meant for work on ElevenAgents voice and chat agents, and they appear in the tool list of the ElevenLabs plugin in the Claude marketplace.